**Ruling out connectivity problems in Zoom Windows authentication**

Opening zoom.us in a browser is one of the tests that the partner-built Zoom plugin, in Anthropic's knowledge-work-plugins repository, suggests for network trouble during Zoom Windows SDK authentication. Its list also covers the internet connection itself, Windows Firewall settings, and turning antivirus off temporarily as a test. Behind a corporate proxy, proxy configuration may be required. These steps apply when authentication times out or returns code 5, `AUTHRET_NETWORKISSUE`.